For a task confined to files in the sandbox, such as renaming a function across a project, you may want an agent without the built-in web tools. In Claude Managed Agents (beta), including the toolset enables all eight tools by default, so the two web tools have to be switched off by name while the other six stay on. That takes two entries in the `configs` array, one for `web_fetch` and one for `web_search`:

```json
{"type": "agent_toolset_20260401", "configs": [{"name": "web_fetch", "enabled": false}, {"name": "web_search", "enabled": false}]}
```